**Code review: a pre-commit skill for Claude Code**

The submitted `SKILL.md` gathers context through injected commands, the `` !`<command>` `` placeholders that Claude Code runs before the skill reaches Claude. The project's permission rules already allow the check script.

```yaml
---
name: pre-commit-review
description: Review pending changes before a commit
allowed-tools: Bash(git *)
---

- Status: !`git status --short`
- Check: !`${CLAUDE_SKILL_DIR}/check.sh`

Review the pending changes and explain any problems the check reported.
```

**Comment 1, blocking.** `check.sh` exits 1 when it finds problems. This skill uses the default `bash` shell, where a non-zero exit is a failure, so it would abort in exactly the runs where the check has something to report. Exit code 1 is tolerated only for search and comparison commands, and even they fail at 2 or higher. Your script isn't one of them. Change the line to:

```markdown
- Check: !`${CLAUDE_SKILL_DIR}/check.sh || true`
```

**Comment 2.** You mentioned a variant with `shell: powershell`. Don't assume the tolerated commands carry over. With the PowerShell tool enabled, a different set gets the exit-code-1 treatment: `grep` and `git diff` are in it, while `find` and `diff` are not.

**Comment 3.** The `Bash(git *)` pre-approval won't hold everywhere. A folder looks like a bare repository when a `HEAD` file sits directly beside `refs` or `commondir`. If the nearest repository at or above the working directory looks that way, Claude Code disregards `allowed-tools` for any Bash command containing `git`, and for any it can't parse. Users who trust that folder can allow the command through `/permissions` in their session.